Assistant message prefill, meaning a request whose last message is a prefilled assistant message, is not supported on Claude 4.6 and later models or on Claude Mythos Preview. The Claude API rejects such a request to any of these models with a 400 `invalid_request_error`:

```json
{
  "type": "error",
  "error": {
    "type": "invalid_request_error",
    "message": "This model does not support assistant message prefill. The conversation must end with a user message."
  }
}
```